# The "Claude is using this device" badge

**Claude is using this device** is a badge that appears above the screen in Claude Code Desktop's iOS Simulator pane while Claude is driving the simulated device. Hold off tapping until the badge clears, so that the result reflects the app rather than your input. The caution matters because you and Claude control the same device. The pane is in public beta on macOS.